**Server-side fallback plus Resumable Messages: what the response keeps**

Server-side fallback passes a refused turn to a fallback model. When the Claude API request also enables Resumable Messages (beta, header `resumption-2026-10-08`), a refusal can fall back even if it occurs inside a tool call. The blocks that the refusing model completed stay in `content`. A block that it left incomplete doesn't stay, and the application should remove that block from its display.